A platform engineer named Rahul wrote a piece of code that supplies credentials while Anthropic's Python SDK sends a request. When it fails with an ordinary Python exception, the request is attempted again and the failure shows up as a connection problem, which is not what went wrong.

The CLAUDE.md guide in anthropics/anthropic-sdk-python explains this behaviour. The SDK's send loop wraps any exception that does not derive from `AnthropicError`, the root of the SDK's error hierarchy, as `APIConnectionError`, and that error gets retried.

The rule that follows is that in-flight errors derive from `AnthropicError`. It covers anything raised while a request is in flight: credential providers, auth flows, middleware and transports. Rahul changes his credential provider to raise an `AnthropicError` subclass, so the send loop no longer wraps the failure as `APIConnectionError`.